Halving the token bill for a Claude Opus 4.8 job is a matter of how the requests are submitted. A workload of 10 million input tokens and 2 million output tokens costs $100 at the base rates of $5 and $25 per million tokens. The same workload costs $50 under the 50% discount on input and output, which comes with the Batch API.